**During testing I reopened the same Claude approval URL from my browser history and got an error page. Our redirect handler never fired. Is that a bug?**

That's the expected behavior. In Claude Platform OAuth linked billing, which is in beta, the `request_uri` behind an approval works exactly once, so your second visit reused a spent value. It also expires 10 minutes after you create it, which means even an unopened one goes stale. For both a reused and an expired `request_uri`, the approval page shows an error and leaves the browser there, so your app receives no redirect. To run the flow again, create a new pushed authorization request and send the person to approve with that.